**Q: Restream plugin for Claude: which tools handle events?**

Seven tools in the Restream plugin for Claude cover event management. For the events themselves there are create_event, edit_event, get_event and list_user_events, which by their names create an event, change it, fetch one event and list a user's events. For destinations, the platforms a stream goes out to, there are edit_event_destination and list_event_destinations. The seventh is enable_event_external_scheduled_broadcasts, whose name refers to externally scheduled broadcasts for an event. All seven appear in the tool list on Restream's Claude marketplace listing.